**Worked example: a team lead maps duplicated AI work**

A lead of a six-person team, where each member uses AI alone, tries the "Find your team's repeats" exercise from Claude Academy's course "Building effective human-agent teams." The first step is to list three questions the team asks most weeks. Her list reads:

1. What did we decide in the last meeting?
2. What is on the calendar this week?
3. What is left to do before launch?

She gives the list to an AI with the course's prompt, stating the team size and that everyone currently uses AI on their own. The prompt asks the AI to do three things for each question: ask her who else on the team probably asks it too, describe what goes wrong when the team's answers differ, and say what would change if one shared AI agent answered it once where everyone could see it. The AI is told to keep the reply to a short table.

Her first two questions match situations the course uses to explain multiplayer AI, the arrangement in which humans and agents work together in a shared space. There, a request to summarize a meeting's decisions is visible to every human and agent in the space, and so is a request to update the calendar.

The effect extends past a single week. Over time, what is visible in the shared space becomes knowledge the team can build on, which lets its humans and agents work proactively toward a common goal. She saves the table, since the course asks learners to keep it for the last lesson.